**Admin role, homepage, and endpoint control for connector sign-up**

The Admin role in a Claude Console organization is one of the things a developer needs in order to offer sign-up with Claude from a connector, which is in beta. Two other requirements concern control. The developer must have a homepage on a domain that they can prove they control, and they must control their authorization endpoint and login page. That last requirement stands even when a vendor hosts the endpoint and the page.